Requests that start failing right after a harness rewrites an old message, swaps its tool list or edits its system prompt may have hit a default of the Claude API. Wherever the preserved-thinking check is enforced, such an edit invalidates thinking blocks and the request is refused. Dropping the failing blocks is the alternative, but it is opt-in and in beta: without the beta header, neither the opt-in field nor the response's list of dropped blocks is available. Hard-coding assumptions is risky, since releases change the set of checked models and the result of failing.